`CMA_plan_big_execute_small.ipynb` examines the economics of the orchestrator pattern on Claude Managed Agents. In this notebook from anthropics/claude-cookbooks, a frontier orchestrator delegates the token-heavy web reading to cheap parallel workers. The setup is measured against a rigor-matched solo-frontier control. Cost is metered per thread with `usage.list_cost`, and a session `budget` acts as the guardrail on fan-out. The amount of a Managed Agents budget is given in cents, so "500" is $5.